**Giving MCP server features a visual identity**

A person browsing the tools, prompts and resources of a Model Context Protocol (MCP) server finds available functionality more easily when items carry an image. The implementation itself can have a visual identifier too. Revision 2026-07-28 of the MCP specification standardizes how a server exposes such images so that interfaces can show them as visual context, and the mechanism is the `icons` property.